The official MCP (Model Context Protocol) TypeScript SDK provides four things, according to the Node/TypeScript guide in Anthropic's mcp-builder skill: the `McpServer` class for server initialization, the `registerTool` method for tool registration, Zod schema integration for runtime input validation, and type-safe tool handler implementations. The guide describes v1 of the SDK, `@modelcontextprotocol/sdk`, and is intended only for projects that already depend on that version.